**Which events belong in the filter?**

A board game publisher's dashboard shows rulebook playtest analyses. After a server restart, the developer downloads every event in the session and isn't sure which ones describe the jobs.

Each analysis is a workflow run in Claude Managed Agents (beta), the execution of a program that the agent wrote to run many agents in phases. Six event types are enough when listing the session's events with a `types` filter.

- **State:** `workflow_run.created`, `workflow_run.status_running`, `workflow_run.status_idle` and `workflow_run.status_ended`.
- **Progress:** `workflow_run.phase_started` and `workflow_run.phase_ended`.

Two cases need care. A run that has been created but has no status event hasn't started running, so the dashboard can label it "not started." A run that paused after a `user.interrupt` might still show as running, so "running" isn't proof of activity on a session that someone interrupted.